# Forum thread: "My users name documents but never paste links"

**Question.** My Python app offers Claude's web fetch tool through the Messages API with `claude-opus-5-6`. People type things like "read the README from the anthropics/anthropic-sdk-python repository" and give no address. Web fetch only accepts URLs that already appeared in the conversation. What can I do, and how will I see what the fetching costs?

**Accepted answer.** Enable web search alongside web fetch. URLs from web search results are an allowed source for web fetch. When both tools are on and the user names a page or document without a URL, `claude-opus-5-6` finds it with web search and then fetches that result. Both definitions go in a single `tools` list:

```python
client = anthropic.Anthropic()

response = client.messages.create(
    model="claude-opus-5-6",
    max_tokens=4096,
    messages=[
        {
            "role": "user",
            "content": "Read the README from the anthropics/anthropic-sdk-python repository",
        }
    ],
    tools=[
        {"type": "web_search_20250305", "name": "web_search", "max_uses": 3},
        {
            "type": "web_fetch_20250910",
            "name": "web_fetch",
            "max_uses": 5,
            "citations": {"enabled": True},
        },
    ],
)
print(response)
```

The same tool list handles open-ended prompts such as "Find recent articles about quantum computing and analyze the most relevant one in detail".

**Follow-up on cost.** Web fetch has no additional charge on the Claude API. You pay standard token costs for whatever fetched content enters the conversation context. To see the activity, read the response's `usage` object: `usage.server_tool_use.web_fetch_requests` counts the fetches. One sample response shows `1` there, alongside 25,039 input tokens and 931 output tokens.